**Checking eligibility before a model switch**

Finding out whether zero data retention (ZDR) can be kept is the step that Anthropic recommends to ZDR customers ahead of one particular model change. Having ZDR already does not settle the question, because the new model requires data retention by default, and on the Claude API an ineligible ZDR customer gets errors until retention is turned on. Anthropic published this recommendation on Dec 21, 2026, and it applies to switching to Claude Opus 5.6.